A hobbyist is writing a long-running Ruby process that uses Claude Managed Agents to help moderate a chess club's message board. He signed in once from the terminal with `ant auth login`, the sign-in command of the `ant` CLI, and assumes that the library will keep the sign-in fresh for as long as the process runs.

That assumption does not hold. Through at least version 2.22.0 of the `anthropic` Ruby gem, the client never renews an `ant auth login` sign-in. The Anthropic Ruby SDK does use such a profile when the client is built without arguments:

```ruby
client = Anthropic::Client.new
```

Using the profile and renewing it are separate matters, and on those gem versions the client does only the first. The same constructor also resolves `ANTHROPIC_API_KEY` or `ANTHROPIC_AUTH_TOKEN` from the environment, so his process has other credential sources available besides the CLI sign-in.